A person contesting a DMCA takedown faces exposure of their own: the counter-notice is sworn under penalty of perjury, and that statement is real. Liability reaches counter-senders as well as the senders of the original notices. The provision behind it is §512(f), and Anthropic's ip-legal takedown skill (claude-for-legal repository) raises this two-way liability in the warning gate of its counter mode, `/ip-legal:takedown --counter`.